How much thinking and tool choice code breaks on Claude Fable 5.2 depends on the starting model. Two Messages API rules are in play: adaptive thinking can't be turned off, and tool use can't be forced.

- **Zero changes:** migrating from Claude Opus 5.5, Claude Opus 5.6, Claude Mythos 5.1 or Claude Fable 5.1.
- **One breaking change, forced tool use:** migrating from Claude Mythos 5 or Claude Fable 5, where thinking is already adaptive at all times.
- **Two breaking changes:** migrating from Claude Opus 5 or any Claude Opus model before it.